**Our team runs Sonnet for everyday work and only switches to Opus for heavy analysis, to keep costs down. Anthropic still recommends that split, right?**

No. In its November 12, 2026 article on Claude Opus 5.5, Anthropic said that habit is worth reconsidering. It recommended Opus 5.5 as the "daily driver" for knowledge work, meaning the model a person leaves selected for research, analysis, and writing or producing memos, reports, spreadsheets, and decks. Anthropic's reasoning was about total work rather than the token rate alone: a more capable model can finish a task by doing less work, and that can offset much of its higher price per token. The wording was "much of," so Anthropic did not claim the price difference disappears entirely.